On her first morning with Anthropic's Claude for Legal plugins, a junior attorney named Rosa faces a long list of systems that she could link. She has twenty minutes and asks which comes first.

The repository's README is direct: connect a research tool before setting up anything else. Every plugin ships with legal research connectors already configured, namely CourtListener, Trellis, Descrybe, Solve Intelligence and others depending on practice area. A connector is an MCP server that wires Claude to an outside data system. Rosa authorizes the research connectors once.

From then on, the README says, Claude pulls from authoritative sources and verifies its citations against current databases instead of relying on training knowledge. It gives the reason for the ordering too: "The connectors are what make the cites trustworthy." Without a research tool, citations are unverified.